A manual loop has to know how one browser action ended before it can decide whether to run the next, since Claude's browser use tool forbids running a turn's calls past a failure. Anthropic's two examples for the beta browser toolset differ in syntax here. Python uses a plain call on the driver, `browser.tool_result(call)`, without `await`. TypeScript handles the calls one after another and waits for each:

```typescript
const result = await browser.toolResult(call);
```

The comparison `result.is_error === true` then marks that call as failed.